Priya, a backend developer, got through a Claude Academy course in an afternoon break even though the catalog lists it at 4 hours. Suspecting that a timer runs in the background, she has left a lesson tab open on her second monitor to pad her hours before taking the last quiz.

She can close the tab. Durations shown on Claude Academy courses are estimates meant to help learners plan their time. Completion depends on working through the lessons and passing the quizzes, and time spent plays no part. Priya can take the remaining quiz now, and passing it earns her the completion badge, the same one a learner who needed the full 4 hours receives.